Priyanka, an analyst with an Enterprise Standard seat, wants Claude to work through several questions about a support-ticket export in parallel. She sees a **New project** button in claude.ai chat and assumes her company has enabled the feature.

What she wants is Claude Code Projects, in public beta, and on Team and Enterprise plans it must be turned on for the organization. The **New project** button on the **Projects** page in claude.ai chat or Cowork proves nothing, because it also creates classic projects, the earlier kind that groups conversations and files but has no threads (parallel worker sessions).

The reliable check is opening claude.ai/code/projects/browse in a browser, a page that opens on Enterprise **Standard** and **Chat** seats too. If no **New project** button appears there, Priyanka should ask an Owner of her organization.